Dana runs a landscaping crew and wants one sitting that tells her whether Friday's wages are funded, helps bring in money if they are not, and gets the pay run ready. The plan-payroll skill covers that sequence. It belongs to Anthropic's Small Business plugin, kept in the anthropics/knowledge-work-plugins GitHub repository, and it chains three other skills in order.

First, cash-flow-snapshot forecasts cash across the payroll window. Second, invoice-chase ranks overdue invoices and drafts reminders to close any gap. Third, payroll-prep assembles timesheets, flags every anomaly and stages the run. The order follows the worry itself: know payroll is covered, close the gap if it is not, then run it.

One action stays with Dana. The chain never presses the payroll button, so she submits the run herself.